**Middleware in the Anthropic Ruby SDK wraps the whole call once and only sees successful responses, yes?**

Both halves are mistaken. Middleware runs per attempt, inside the retry loop, so a retried request passes through it again. It receives an immutable `APIRequest`, and it gets an `APIResponse` for every status, error statuses included. To have a failure retried, middleware opts in with `Errors::RetryableError`, either by raising it or by wrapping it anywhere in the exception's `cause` chain. These rules come from CLAUDE.md in the anthropics/anthropic-sdk-ruby repository.